**Q: Say my Claude API limit is 60 requests a minute. I fire off 20 at once, stay quiet for the rest of the minute, and still get rate limit errors. How, when 20 is well under 60?**

A per-minute figure doesn't mean that you can spend it in any pattern within the minute. The Claude API can enforce rate limits over shorter intervals. A limit of 60 requests per minute (RPM) might be enforced as 1 request per second, for instance.

Under that kind of enforcement, 20 simultaneous requests are a short burst that can exceed the limit and trigger rate limit errors, even though your total for the minute looks fine. Spreading the same requests out over time, for example through a queue that releases them at a steady pace, fits this behavior better than sending them together.